**I'm filling in the risk section of a design doc for adding Claude login. What should I record about the feature's maturity?**

Record that signing in with Claude is a Beta Service, meaning prerelease software. Two risks follow directly. First, endpoints, parameters, and behavior can change during the beta, and such a change could affect your integration. Second, the feature might not be suitable for production use.

For the contractual line in your doc, note that it is provided under your agreement with Anthropic (the Commercial Terms of Service, for example) and the Service Specific Terms:

- https://www.anthropic.com/legal/commercial-terms
- https://www.anthropic.com/legal/service-specific-terms